A neuroscientist's renewal application describes fundamental work whose payoff lies far ahead. One reviewer writes that there is no sign of near-term benefit, and he is unsure how to reply without overpromising.

In Anthropic's bio-research plugin, the scientific-problem-selection skill's Optimization Function Selection reference labels this a "time horizon mismatch": the scientist is doing long-term fundamental research while reviewers want immediate impact. It attributes the problem to different value systems about when impact should materialize. Its remedy has two parts. The scientist articulates the time horizon explicitly, and then provides historical examples of similar timelines. So the neuroscientist states plainly in the proposal the span over which he expects results to matter, and he supports that span with earlier research whose impact arrived on a comparable schedule.